Priyanka is a junior engineer who learns best by doing. Her team has adopted a tool for managing infrastructure from Claude Code, and she would rather try it on working cases than read about it in the abstract.

Her team's tool is Turf, the self-hosted, autonomous infrastructure-as-code plugin built on OpenTofu, and it ships with a command made for learning:

```
/turf:guide
```

The Claude marketplace listing describes it as "A hands-on walkthrough of Turf on real examples, one use case at a time." That fits Priyanka's habit, since she can take each use case separately. The walkthrough runs only when the user types `/turf:guide`, so it begins when she enters the command and will not start by itself while she is doing other work.